**Q: When did Claude Security show up in Claude Code, and what was actually announced?**

Anthropic announced it on Jul 22, 2026, in a changelog entry titled "Vulnerability scanning in Claude Code." The entry said that Claude Security now ran inside Claude Code as a plugin and labeled the release as beta. It described three jobs for the plugin: finding vulnerabilities, verifying them, and then drafting patches. Applying those patches was left to the user. The entry illustrated this with a Claude Code terminal in which the `/claude-security` command finds a verified SQL injection and writes a patch for it.